**Q: I'm a little nervous about hooking an AI app up to my Render account. Won't my database connection strings end up in the conversation?**

Render's official MCP server, listed as the Render connector in the Claude marketplace, is built with that concern in mind. According to its marketplace listing, the server is designed to keep secrets out of the AI app's context, meaning the material the model works with, and it gives connection strings as the example. Note that this is the listing's statement of design intent. The listing doesn't describe the mechanism behind it.